**Q: I'm reading agents through the Anthropic Terraform provider and want a custom tool's parameter definitions. Those come back as nested Terraform attributes like most of the tool settings, don't they?**

They don't. In the `anthropic_beta_agents` data source, the parameter definitions are in `items.tools.custom.input_schema`, and that attribute's type is String. The string holds the JSON Schema for the custom tool's input parameters, so the whole schema arrives as one value instead of as a nested attribute for each parameter.

Among the four read-only attributes of `items.tools.custom`, three are Strings: `name`, `description` and `input_schema`. The only nested one is `permission_policy`, the tool's permission policy, which has the attributes `always_allow`, `always_ask` and `auto`.